# The Life of a QuickDesign MCP Token

QuickDesign lets claude.ai call its tools through a remote MCP server, which a user adds as a custom connector. Access is granted by an OAuth flow: the user logs in to QuickDesign, clicks Allow on a consent screen, and claude.ai receives a token in the background. The quickdesign skill, published in the anthropics/claude-plugins-community repository, describes how that token is scoped, stored, refreshed and revoked.

**Scope.** Each token from this flow is scoped to `aud: 'mcp'`. That marking separates it from the regular JWTs (JSON Web Tokens) that the same user holds for the QuickDesign CLI and the web.

**Storage.** By the skill's account, QuickDesign's servers keep the tokens hashed at rest. The plaintext, it says, exists in only one place, which is claude.ai's secure storage.

**Refresh.** A chat that was working can return `401 invalid_token` partway through. The skill's troubleshooting table names the likely cause as refresh-token rotation hitting a race. Because claude.ai will auto-refresh on the next call, the listed remedy is to send the same prompt again.

**Revocation.** The user can end a token's access whenever they choose. One route runs through QuickDesign account settings, and the other is to remove the connector in claude.ai.